Starting a session is the last of three steps when building the customer side of a Zoom Cobrowse SDK integration. Before it, the integration should initialize the SDK and then fetch a token, one that is server-generated. This sequence of initialization, token fetch and session start is the guidance given under the heading "Customer Integration" in `customer-integration.md`, an example in the `cobrowse-sdk` skill. That skill belongs to the Zoom plugin for Claude, a partner-built plugin found under `partner-built/zoom-plugin` in the anthropics/knowledge-work-plugins GitHub repository.